**Q: What sort of task is Claude Managed Agents really meant for? A concrete case would help.**

Think of work that runs long and happens asynchronously. Claude Managed Agents (beta) is best for tasks that take minutes or hours and need multiple tool calls before they are done.

One example is asking Claude to refactor a large codebase: it reads files, runs commands, edits code and repeats those steps. Another is a research job that browses many web pages and writes up the findings. Your application starts a session, which is a running agent instance working on that specific task, and Claude runs the tools autonomously and streams results back. For a custom agent loop with fine-grained control, the Messages API is the better fit.